**I thought a session that Claude started always needed my OK before it could launch further sessions. In Auto mode I just saw several appear with no prompt. Is that expected?**

Yes, your understanding predates Claude Desktop v5.11492.0 (2026-11-12). That release changed Auto mode in local Code sessions: a session that Claude started can start more sessions for its task with no approval from you, provided Auto mode's check allows it. The release also set two limits. At most 10 sessions can be started this way per message that you type, and at most 5 at once. The change was described for Auto mode in local Code sessions.